**Started Claude Code at the repo root, and the skill in `apps/web/.claude/skills/` isn't in the `/` menu. Broken?**

No, skills below your starting directory are loaded on demand. A skill in a `.claude/skills/` folder beneath where you launched Claude Code doesn't load at startup. Until Claude first reads or edits a file in that subdirectory, it is absent from the `/` menu and can't be invoked by name. After that first file access, it stays available for the rest of the session.

To load it sooner on Claude Code v2.1.257 or later, add the subdirectory:

```text
/add-dir apps/web
```

One caveat: with the sandbox on, and until you restart after turning it off, file access doesn't load these skills. Start Claude Code in the subdirectory or use `/cd` then.